Enforcement fields are the fields of a user profile that report restrictions and bans, and on Claude Platform on AWS they come with a gap: they don't always report them. A user profile is the record whose ID attributes requests to one end customer. Because reporting is incomplete on this platform, a profile whose enforcement fields show nothing has not been confirmed to be free of a restriction or ban.